**Q: I always think my explanation is clear until I'm standing in front of people. Can I practice out loud with Claude somehow, without typing the whole talk?**

Yes. Use Claude's voice mode on your mobile device: you deliver the presentation aloud, voice mode transcribes it, and Claude gives feedback. Saying the findings out loud exposes unclear explanations before the actual talk. Tell Claude what to listen for first, for example: "I'm going to present my main findings as I would during the actual presentation. Tell me if my explanation is clear, if I'm missing important nuances, or if I should emphasize different aspects." That prompt gets you comments on clarity, missing nuance and emphasis.